Break-even, in Anthropic's cache duration measurement, is the share of turns preceded by a pause at which the 5-minute and 1-hour prompt cache settings cost the same. On a 20-issue triage job run on the Messages API in August and September 2026, it was about 3.3% of turns on Claude Sonnet 5, 3.1% to 3.2% on Claude Opus 5.5 (at `medium` and `high` effort), and about 3.1% on Claude Sonnet 5.5. Each figure is the median of per-session values that a cost model computed from turn-by-turn context sizes.